Anyone tracing Anthropic's model deprecations on the Claude Platform will find an announcement dated September 4, 2024. It came before the retirement of the same models on November 6, 2024, and well before the January 21, 2025 deprecation of Claude 2, Claude 2.1, and Claude Sonnet 3. The models deprecated in the September 2024 announcement were the Claude 1 models.